A high number of watchers on a Confluence page indicates important shared content, and a recent update matters because brand guidelines change over time. PDF brand guides may be uploaded as page attachments, so those get searched too, and in a space with a hierarchical page tree the advice is to locate the brand root page and then explore the child pages under it. All four tips belong to the Atlassian Confluence search strategy in the discover-brand skill of Brand Voice, Tribe AI's plugin for Claude Cowork.